Sergei maintains automation for an open-source project. A scripted cleanup that fed file names into a delete command is suddenly refused, and a GitHub workflow now lacks permission for a command that only reads.

Both follow from breaking Bash permission changes in Claude Code 2.1.347. First, allow rules such as `Bash(rm *)` and `Bash(sed *)` no longer cover those commands when `xargs` runs them. They now ask, or are refused in `claude -p`, which is how Sergei's cleanup runs.

Second, in Agent SDK apps and Claude Code GitHub Actions, read-only Bash commands that contain shell syntax, such as `$` or brackets, need the app's permission or a `Bash` allow rule. Sergei adds an allow rule for the workflow's command, and he stops counting on `Bash(rm *)` to cover deletions made through `xargs`.